**Where pipelines, specialists and procedures live**

A pipeline job that fans out, verifies and then rolls up is run with the `/workflows` command and stored under `workflows/`. When such a job, or a skill, needs a narrow judgment, it delegates to one of the specialists in `agents/`. The steps, templates and domain reasoning that Claude reads as procedures are kept in `skills/`. These three directories form the layout of Anthropic's experimental Claude for Healthcare plugin.